Which of the scripts in a materials-science lab's simulation agent eat the most time? A researcher has been grepping timestamps out of container output to find out, and wonders whether the API could report each tool call to the lab's tracing system.

The lab runs a Claude Managed Agents (beta) self-hosted sandbox, where bash, file operations and code execute in its own container. For those tools, the API emits no OpenTelemetry tool spans. They come from the SDK environment worker, the `EnvironmentWorker` available in Python, TypeScript and Go, which emits them in its own process.

Each work item gets one `anthropic.environment.work` span, with the tool spans grouped beneath it, so that is the name to search for. The spans appear once a tracer provider is registered in the worker's process and the sandbox can reach the lab's tracing backend.